**Handing one agent to other platforms versus running your own workspace**

To hand a single Claude Managed Agent to other agent platforms, Anthropic's quickstart README advises publishing that agent as a purpose-built tool, for example `ask_research_specialist`, giving each caller its own key and offering a continuation token for turns that run past the client's timeout. Operating your own workspace from a chat window calls for a different design, one that drives all the agents the server's credentials reach using raw session primitives. The README calls this the "remote-control" shape, and it is the one that `managed-agents/mcp-server-typescript` in claude-quickstarts implements.